**Q: I want our most-invoked skills first. What can the Claude skill usage endpoint sort by, and why did sorting fail once I filtered to one product?**

Set `order_by` on `GET /v1/organizations/analytics/skills` (Claude API, Claude Enterprise plan). It accepts `skill_name` (the default), `attributed_list_price`, `distinct_user_count`, `estimated_overage_spend` or `invocation_count`, and any other value returns a 400.

```http
GET /v1/organizations/analytics/skills?date=2026-03-10&order_by=invocation_count
```

The failure came from the product filter. Sending `order_by`, or `order` without `order_by`, returns a 400 if the request also has `group_by[]` or a filter on `product`, `rbac_group_id` or `user_id`. For those requests, drop the sort parameters and rank the rows in your own code.